A charter-bus operator's developer copied a tunnel configuration from a colleague's laptop and adjusted it by hand. Now Claude's connector for the fleet server doesn't work, and it's unclear which line is wrong.

In a Docker Compose install of a Claude Enterprise MCP tunnel, two settings in `config/tunnel-client.yaml` deserve a look.

The first is `servers`. The subdomain of the connector URL must match a route in the install, and on Docker Compose it must also appear under `servers`. Check this when adding the connector fails or no tools appear.

The second is `proxy.url`, which must be `http://mcp-proxy:8080`. Check it when the tunnel client's `doctor` diagnostic fails its `local proxy` check. For that failure, also read the proxy's logs and look up the error among the proxy errors.